Control characters, format characters, and the line and paragraph separators U+2028 and U+2029 are not allowed in the location of a memory in a Claude API memory store. The location string also has to be in Unicode Normalization Form C. An application that builds locations from text such as file names should check for both conditions before it sends the value as the `path` body parameter of the beta Create a Memory endpoint.